Before she lets an AI tool onto lab machines, a Research IT manager wants to know what limits the code it runs, the files it opens and the outside sites it contacts.

Claude Science has three controls that address her questions. It has an OS-level sandbox, meaning isolation at the level of the operating system. It has a deny-by-default network egress allowlist, so outbound connections are refused unless the destination is on the list. It also has a human-approval broker, which gates code execution, file access and remote compute behind a person's approval.

Anthropic's Claude Science adoption roadmap says Research IT will want to review all three during the foundation phase, the first stage of a rollout and the one that precedes the pilot. Claude Science runs locally, and the roadmap lists IT and data-governance review of the local install, sandbox and network allowlist among that phase's actions.